**Q: I believe `/chronology` only puts privilege flags on individual entries when the documents are mixed or unscreened. Is that correct, and what earns an "ok"?**

Correct. In Anthropic's litigation-legal plugin, the `/chronology` skill applies per-entry flags only when the privilege posture is B-mixed, the choice for mixed or not-yet-screened documents. Each entry then gets one of three states: `priv: ok`, `priv: flag` or `priv: review`. The governing rule is never to decide silently that a subjective privilege test isn't met.

`priv: ok` is narrow. It is reserved for material that is confidently non-privileged, with no plausible privilege theory. The skill's examples are filings, regulatory correspondence, public documents and counterparty communications that don't involve the client's counsel.